# Worked example: reading `default_model` from the Compliance API

An administrator wants to know which model and effort level new conversations start with. A call to GET `/v1/compliance/organizations/{organization_id}/settings` returns this entry in the `settings` array, with a placeholder standing in for the model name:

```json
{
  "name": "default_model",
  "type": "default_model",
  "value": {
    "api_name": "<model>",
    "effort_level": "medium",
    "effort_level_enforced": false,
    "enforced": true
  }
}
```

Because `api_name` holds a value, the organization has a specific default model. A null there would mean it uses the model Anthropic recommends. The `effort_level` is `medium`, one of `low`, `medium`, `high`, `xhigh` and `max`; null would mean that the model's own default applies.

Next come the two enforcement flags, which concern members who made their own choices earlier. With `enforced` true, the default model applies to new conversations even for someone who previously picked another model. With `effort_level_enforced` false, `medium` is not imposed over a member's earlier effort choice. Were it true, `effort_level` would apply to new conversations on the default model despite that choice.

The administrator still cannot conclude that everyone starts on this model. Members of a custom role with its own default get that role's default instead. In unified Chat and Cowork, efficient mode or the model router replaces the organization-wide default. Even under enforcement, the starting model and effort level can depend on the product and on other settings.

Had the entry been missing altogether, either no single organization-wide default exists or the default is not a publicly available model.